# How to List a Claude Plugin and Its MCP Server in the Directory

These steps assume a plugin that contains skills (instructions that teach Claude your workflows) and an MCP connector that points at a remote MCP server you host.

1. **Confirm who submits.** Any person on a paid Claude plan can submit to the directory. On Team and Enterprise plans, the submitter is an Owner.

2. **Put your skills inside the plugin.** The directory doesn't accept a skill as a standalone submission. Packaging skills in a plugin is how they get there.

3. **Open the developer portal.** Both submissions are made from claude.ai/directory/manage.

4. **Submit the plugin as a plugin bundle.** This is the listing that gives people everything packaged in the plugin.

5. **Submit the server as an MCP connector.** Doing so gives your organization the connector's own listing and its dashboard.

6. **Pair the two listings.** Pairing is possible because the server was submitted as a connector alongside the plugin.

Two listings do not mean doubled tools. Inside the plugin, the remote MCP server is referenced by its URL, and the directory connector points at the same server. Someone who connects your directory connector and also installs your plugin ends up with one set of tools in Claude. The server supplies the connector, while the plugin adds the skills and points back to that server.